Ingrid is documenting a legacy command-line tool that her predecessor left without comments. One function looks up an MCP tunnel, and she needs to write down exactly which inputs the request takes so that her team can maintain it until it is replaced.

The function calls Get Tunnel, a deprecated endpoint of Anthropic's Admin API: `GET /v1/organizations/tunnels/{tunnel_id}`. Its inputs are few. There is one path parameter, `tunnel_id`, a string holding the ID of the tunnel. There are two listed headers. `anthropic-version` is an optional string, and `anthropic-beta` is an array of `AnthropicBeta` values. For existing integrations on this endpoint, the beta value is `mcp-tunnels-2026-05-19`, used with the `org:manage_tunnels` scope.

Her notes should also record that the endpoint will be removed after a migration window and that `/v1/tunnels` on the Claude API supersedes it.